Shell command requests from Claude are not tied to one cloud. On Google Cloud, both the Google managed and the Anthropic managed offering of Claude Models support them. On the Amazon side, Claude Platform on AWS, Amazon Bedrock and Amazon Bedrock (bedrock-runtime) do as well. Microsoft Foundry and the Claude API itself complete the list. The feature common to all seven is the bash tool, with which Claude names a command and the developer's application runs it.